**Directory connector listing URL**

The listing URL is the permanent address that a directory connector (an MCP server listed in Anthropic's directory) has after publication. It is built from the connector's slug:

```text
https://claude.ai/directory/connectors/SLUG
```

For example, `https://claude.ai/directory/connectors/dovetail` opens the Dovetail listing with its description and screenshots. The developer receives the slug when the submission is approved, and the slug can't change afterward.